**`CLAUDE_CODE_DISABLE_DANGEROUS_RM_TIMEOUT`**

`CLAUDE_CODE_DISABLE_DANGEROUS_RM_TIMEOUT` is a Claude Code environment variable, requiring v2.1.281 or later, that changes how critical-path removals (commands such as `rm -rf ~`) are handled. A value of `1` turns off the time limit and denials that `auto` and `bypassPermissions` modes apply to them. Such removals then go to the classifier in `auto` mode. In `bypassPermissions` mode they get an untimed prompt wherever Claude Code can show one. Claude Code ignores a copy delivered through a settings `env` block, so define it in the launching environment.

```bash
export CLAUDE_CODE_DISABLE_DANGEROUS_RM_TIMEOUT="1"
claude
```